# Worked example: labelling Claude Tag work in a self-hosted Claude Code session

A platform team runs a Claude Code self-hosted environment (public beta on Team and Enterprise plans) and wants commits labelled with the session creator and the Slack thread. Wrapper scripts exist for per-session setup that the runner can't do alone, such as creator-scoped short-lived credentials, environment-specific secrets, language toolchains, and resource limits, so the team prepares its labels there. The `TEAM_*` names below are the team's own.

```bash
#!/bin/sh
export TEAM_CREATOR="${CCR_SESSION_ACCOUNT_EMAIL:-unknown}"
export TEAM_CHANNEL="${CLAUDE_CODE_REMOTE_SLACK_CHANNEL_ID:-}"
export TEAM_THREAD_TS="${CLAUDE_CODE_REMOTE_SLACK_THREAD_TS:-}"
export TEAM_THREAD_URL="${CLAUDE_CODE_REMOTE_SLACK_THREAD_URL:-}"
exec "$CLAUDE_RUNNER_CLAUDE_BIN" "$@"
```

`CCR_SESSION_ACCOUNT_EMAIL` gets a fallback because it is unset when the token has no creator email, as with sessions from the organization's service identity. The runner takes it from `act.email` without checking the signature. That is acceptable for a commit trailer, but if the email gated credential issuance, the team would verify the token and read the claim from it. The value is personally identifiable information.

Each Slack variable has its own default because each can be unset independently, even in a Claude Tag session. The timestamp, such as `1700000000.000100`, can be present when the thread URL is not. A Slack timestamp identifies a message within one channel, so the channel ID, such as `C0123ABCDE`, is kept next to it.

The team starts the runner with `--exec-path`; setting `SELF_HOSTED_RUNNER_EXEC_PATH` would also work:

```bash
claude self-hosted-runner --environment-secret-file /etc/claude/environment-secret --base-dir '<writable-dir>' --exec-path /etc/claude/session-wrapper.sh
```